An engineer at a logistics company maintains a nightly job that archives the staff's claude.ai conversations. Most chats come back fine in one request, but a few months-long planning chats produce responses too large for the job's small worker.

The Get chat messages endpoint of the Compliance API (Claude Enterprise organizations only) returns a chat's full message set in one response whenever `limit` is omitted. Very long chats can be paged with `limit`, `after_id` or `before_id`, and the response carries the cursor fields `has_more`, `first_id` and `last_id`.

```bash
curl --fail-with-body -sS -G \
  "https://api.anthropic.com/v1/compliance/apps/chats/$CHAT_ID/messages" \
  -H "x-api-key: $ANTHROPIC_COMPLIANCE_ACCESS_KEY" \
  -H "anthropic-version: 2026-10-21" \
  --data-urlencode "limit=100"
```

While `has_more` is `true`, the job repeats the request with the previous `last_id` passed as `after_id`. For short chats it can leave `limit` off. The Compliance Access Key needs the `read:compliance_user_data` scope.